Looking for a place to set `display` to `"updates"` on a Claude Managed Agents agent leads nowhere. That value lives under `thinking`, a field that such an agent lacks, which leaves it without any display setting. Turning on progress updates (notes between tool calls) this way is limited to the Messages API, where it is in beta under `thinking-display-updates-2026-08-18`. An app that needs to track what a Managed Agents agent is doing should use session events.